Code execution and file creation leaves control with the person using Claude. You can turn the feature on or off at any time. While it runs, Claude provides user-friendly summaries of its actions, and you can stop those actions whenever you choose. You can also review and audit what Claude did within the sandbox environment where it runs code. On Free, Pro, Max and Ultra plans the toggle is under Settings > Capabilities; on Team and Enterprise plans, organization owners can disable the feature for the organization.